**Q: If I only had a minute, what philosophy does Anthropic's comps skill want Claude to follow when comparing companies?**

The comps-analysis skill in Anthropic's financial-services repository condenses comparable company analysis into seven key principles:

1. Structure drives insight: the right headers force the right thinking.
2. Less is more: 5-10 metrics that matter beat 20 that don't.
3. Choose metrics for your question, because a valuation analysis differs from an efficiency analysis.
4. Statistics show patterns: the median and quartiles reveal more than the average.
5. Transparency beats complexity, which means simple formulas everyone understands.
6. Comparability is king: excluding a company is better than forcing a bad comp.
7. Document your choices by explaining which metrics were used, and why, in a notes section.